Nearly every request to a ski resort's booking assistant is a simple date change. A handful involve group packages with overlapping lessons and rentals, and because of those few, the developer runs all traffic on an expensive Claude model.

Traffic made of mostly routine cases with a few hard ones fits the advisor tool on a cheaper driver. The driver is the cheaper Claude model that handles the requests, and the advisor is consulted for the difficult ones.

The risk lies in deciding when to consult. The pattern needs a cheap signal to gate the consult, such as the resort's booking record being flagged as a group package. With no such signal, the cheaper driver has to spot hard cases itself. Multi-model designs are tradeoffs that exchange cost for intelligence, so the change is validated on the project's eval before it is kept.